Claude Tag notifies running sessions when a Bundle, a named set of access to a team's tools, is attached where they are running. The notice tells those sessions that their access changed. It follows both kinds of attach request in the Claude Tag API, the one for a Slack channel and the one for a Slack workspace. That API is in beta and available to Claude Enterprise organizations only.